An amber bar next to a group in a Claude Enterprise organization's usage settings means 75% of the group's shared monthly amount has been spent, and a red bar means 90%. A dash in the same place indicates that the group has no shared amount. These indicators, along with each group's amount and this month's usage, appear in Organization settings > Usage on the "By group/tier" tab, in the Pooled budget column. Pooled group budgets are in beta.